**"No Metrics in Prometheus" for Claude Code**

"No Metrics in Prometheus" is an entry in Anthropic's `claude-code-monitoring-guide` troubleshooting guide for the case in which Prometheus shows no data although Claude Code telemetry is enabled. It gives three checks: that the Docker containers are running, that Prometheus can reach the OpenTelemetry (OTEL) collector, and that no firewall issue is blocking port 4317. The first two have commands:

```bash
docker-compose ps
curl http://localhost:8888/metrics
```